`desktop_claude_ai_import` is an event that Claude Desktop v2.26454.0 (2026-10-06) added to the desktop OpenTelemetry export for third-party deployments, at log level `info`. It was logged for each Claude.ai history import, whether made by sign-in or from a file. For an import by the built-in Claude.ai sign-in, it named the organization the history came from. That release also added a second event, sent to the deployment's OTLP collector when an SSH host isn't running the sandbox the configuration asks for.